Investigating a real production session without scrubbing a timeline or watching a video is the job that Subtext was made for. It lets Claude agents open such sessions and examine them on their own once the connection is in place. The product describes itself as "session replay built for agents instead of humans," and its Claude marketplace entry is found at claude.com/marketplace/plugins/subtext-connector.